To hand Claude Code a short description of a common issue, such as a button that does not respond to clicks or a typo in an error message, the plugin-dev plugin in Anthropic's claude-plugins-official repository offers an example command that runs with `model: haiku`. The description typed after the command name fills `$ARGUMENTS` in the first line of the body, `Quickly fix: $ARGUMENTS`. The frontmatter also sets `argument-hint: [issue-description]` and `description: Quick fix for common issues`. The command-development skill's `simple-commands.md` places this file at `.claude/commands/quick-fix.md`, and it is called as `/quick-fix`.

```
> /quick-fix button not responding to clicks
> /quick-fix typo in error message
```